A litigation support clerk finds a folder full of charts and needs to tell, without opening them, which one covers prior art and which covers a contract count. Files from the /claim-chart skill (litigation-legal plugin, Anthropic's claude-for-legal repository) are named by chart type and end in the date. Each pattern applies to md, csv and xlsx files:

```
claim-chart-infringement-[patent#]-claim[#]-[target]-YYYY-MM-DD.{md,csv,xlsx}
claim-chart-invalidity-[patent#]-claim[#]-[ref]-YYYY-MM-DD.{md,csv,xlsx}
element-chart-[count-slug]-[side]-YYYY-MM-DD.{md,csv,xlsx}
chart-review-[subject]-YYYY-MM-DD.{md,csv,xlsx}
```

The first line is for patent infringement and names the patent number, claim and target. The second is for patent invalidity and names the reference. The third is for civil charts and carries the count and the side. The fourth is for reviews, identified by subject. So the prior-art chart is the one whose name begins `claim-chart-invalidity`, and the contract count begins `element-chart`.